# Worked example: unlock, trim, rotate and relock a PDF

Suppose `encrypted.pdf` opens with the known password `mypassword`. Only its first five pages are wanted, page 1 needs a quarter turn, and the finished file should have a password again. Every step below adapts a recipe from the pdf skill in Anthropic's anthropics/skills repository.

The password comes off first. The command-line tool qpdf is given the password and the `--decrypt` option, and it writes a copy without protection.

```bash
qpdf --password=mypassword --decrypt encrypted.pdf decrypted.pdf
```

Next, qpdf splits out a page range. The range `1-5` follows `--pages .`, and the new file's name comes after the double dash.

```bash
qpdf decrypted.pdf --pages . 1-5 -- pages1-5.pdf
```

The third command fixes the orientation. In `--rotate=+90:1`, the value before the colon sets a 90-degree rotation and the number after it selects page 1.

```bash
qpdf pages1-5.pdf output.pdf --rotate=+90:1
```

For adding a password, the skill's recipe moves to the Python library pypdf. All pages are copied into a `PdfWriter`, and `writer.encrypt` receives a user password and an owner password before anything is saved.

```python
from pypdf import PdfReader, PdfWriter

reader = PdfReader("output.pdf")
writer = PdfWriter()

for page in reader.pages:
    writer.add_page(page)

writer.encrypt("userpassword", "ownerpassword")

with open("protected.pdf", "wb") as output:
    writer.write(output)
```

The file `protected.pdf` now holds five pages, with the first one rotated, under the new passwords.